sentry-mcp is a popular server in the Model Context Protocol (MCP) ecosystem, the collection of servers that connect Claude to common development tools and services. Its function is to let Claude automatically discover and fix bugs logged in Sentry. Claude Code can connect to a server of this kind through the MCP client that is built into it.